A policy assistant at a city council office has to brief her boss on urban heat, using this month's news coverage and a few academic papers. She has no budget for a paid search service and wants lookups that do not use up many tokens.

The TinyFish plugin for Claude includes `tinyfish-research`, its default component for web search and page reading, and it is listed as free. It searches the web for current information, news articles or research papers, which covers both kinds of material in her brief. The TinyFish listing in the Claude marketplace describes it as "faster and more token-efficient than built-in search and fetch"; that comparison is the listing's own claim. Because her task is to find and read material, with nothing to click through or submit, `tinyfish-research` is the relevant component.